Before a team workshop on making Claude agents faster, Gideon has to prepare a dozen laptops. Some still have an older Python, and he needs an exact list of what to install.

For the Claude Cookbook notebook "Latency Optimization on the Claude API", each machine needs an Anthropic API key to call the Claude API and Python 3.11 or later. Four packages are required: `anthropic` at version 2.2.0 or later, `matplotlib`, `numpy`, and `python-dotenv`. One notebook cell installs them all:

```python
%pip install --upgrade "anthropic>=2.2.0" matplotlib numpy python-dotenv
```

Gideon also needs the cookbook's folder from the cookbooks repo on each laptop. He should plan for cost too, because a top-to-bottom run uses about $20 in API credits.